Look at the data first when deciding how a Claude customer support bot should get its facts. Is the difficulty sheer volume, with so much static and dynamic context that sending it all each time becomes expensive and slow? That case points to Retrieval Augmented Generation (RAG), which pulls in only what relates to the current query. Does the answer have to be live, like an account balance or the details of a policy? Retrieval based on embeddings falls short there, and the technique to use is tool use.